A support lead at a translation marketplace keeps a spreadsheet of Verification Portal links, one per freelancer agency, and pastes them into replies whenever someone asks. The links were generated once from Claude Platform on AWS, and she treats them as permanent.

They are not permanent. The Create Enrollment URL endpoint in the beta User Profiles API returns a `BetaUserProfileEnrollmentURL` object, and its `url` is valid only until the `expires_at` value in the same object. That value is a date-time string in RFC 3339 format, such as `2026-03-15T10:15:00Z`.

The support tool should read `expires_at` and compare it with the current time before showing a stored link. A new link comes from calling the endpoint with the agency's profile ID:

```
POST /v1/user_profiles/{user_profile_id}/enrollment_url
```

This applies to Claude Platform on AWS; on the Claude API, an action URL is created instead.